**`key` with `repeat`, and literal input with `type`**

`key` presses a single key or a `+`-joined combination given in `text`, for example `"Return"`, `"ctrl+s"` or `"alt+Tab"`. Its optional `repeat` ranges from 1 to 100 and defaults to 1. `type` also takes `text`, but enters that string literally at the current keyboard focus. Both are members of `computer_toolset_20260801`, the Claude API computer use toolset. Pressing Tab four times looks like this:

```json
{
  "type": "tool_use",
  "id": "toolu_...",
  "name": "key",
  "toolset_name": "computer",
  "input": { "text": "Tab", "repeat": 4 }
}
```